**A helper function that adds a prefix everywhere**

The first deployment of a threat intelligence summarizer ran on Amazon Bedrock, so its author wrote a helper that prepends `anthropic.` to the model name whenever a cloud provider is involved. Now the verified organization behind it is adding Microsoft Foundry and Google Cloud, and the helper produces the wrong string.

For Claude Mythos 5, only Amazon Bedrock uses the prefix: `anthropic.claude-mythos-5`. The Claude API, Microsoft Foundry, Claude Models on Google Cloud (Google managed) and Claude Models on Google Cloud (Anthropic managed) all use plain `claude-mythos-5`. A corrected Python helper treats Bedrock as the exception:

```python
def mythos_5_id(platform):
    if platform == "bedrock":
        return "anthropic.claude-mythos-5"
    return "claude-mythos-5"
```

The `"bedrock"` label is the app's own name for the platform. The model requires verification through Anthropic's verification programs.